**Compliance evidence from BigID through Claude: what format, and mapped to what?**

The output is a PDF. In the BigID plugin for Claude, the `bigid-regulations-and-frameworks` skill generates a compliance evidence report using live BigID MCP data, and the plugin includes the official BigID MCP connector alongside it. The report is mapped against a named regulation, law, executive order or supervisory framework. An uploaded custom policy can serve as the thing it is mapped against instead.